# Troubleshooting: an MCP server's `resources/list` reply does not match the 2026-07-28 schema

**Symptom.** A Model Context Protocol (MCP) server that implements protocol version 2026-07-28 answers a request for its resource list with this message, and the message does not conform to the schema:

```json
{
  "jsonrpc": "2.0",
  "id": "list-resources-example",
  "result": { "resources": [] }
}
```

**Check the envelope first.** A successful reply to `resources/list` is a `ListResourcesResultResponse`, made of `jsonrpc: "2.0"`, an `id` of type `RequestId`, and a `result`. The envelope above is correct.

**Check the result next.** The `result` must be a `ListResourcesResult`, which has four required fields: the string `resultType`, the number `ttlMs`, `cacheScope` with the value `"public"` or `"private"`, and `resources`, an array of `Resource` objects. Three of the four are missing here. Leaving out `_meta` (a `ResultMetaObject`) or the string `nextCursor` is fine because both are optional, and additional keys are permitted.

**Do not rely on the compatibility rule.** Clients MUST treat an absent `resultType` as `"complete"` when the result comes from a server on an earlier protocol version. That rule exists for older servers. A server implementing 2026-07-28 MUST include the field, which lets the client decide how to parse the result.

**Fix.**

```json
{
  "jsonrpc": "2.0",
  "id": "list-resources-example",
  "result": {
    "resultType": "complete",
    "resources": [],
    "ttlMs": 600000,
    "cacheScope": "public"
  }
}
```

Confirm that `"public"` is accurate before sending it. Like HTTP `Cache-Control: public`, it declares that the response has no user-specific data, and it allows any client, shared gateway or caching proxy to store the response and serve it across authorization contexts. A list with user-specific data needs `"private"` instead.